**Q: What kinds of things can I attach to an agent deployment through `resources` in the Anthropic Terraform provider?**

Three kinds. The `resources` attribute of `anthropic_beta_deployment` has the optional nested attributes `file`, `github_repository` and `memory_store`. A `file` refers to a previously uploaded file by its `file_id` and has a mount path in the container. A `github_repository` names a repository by `url`, with settings for the clone token, the checkout and the mount path. A `memory_store` names a store by `memory_store_id`, which must belong to the caller's organization and workspace, and has an `access` mode of "read_write" (the default) or "read_only".